**No gain on one family, a small loss on another**

Pass rates held flat for Sonnet executors and dipped slightly for Opus executors when Anthropic tested a reminder to seek advice. The setting was the advisor tool (beta, Messages API), in which an executor model carries out the task and may call a higher-intelligence advisor model for a plan. If your executor is Opus, leave the reminder out. If it is Sonnet, first record when it makes its initial advisor call, then time the message accordingly. That reminder is the mid-conversation nudge.